A yoga instructor runs live classes through a browser app that her nephew built on the Zoom Video SDK for Web. One student writes that she joined the class but nobody could see or hear her, and the instructor wants to know what could be behind it.

The Video SDK web reference in the partner-built Zoom plugin for Claude, kept in the anthropics/knowledge-work-plugins repository, names three causes for a camera or microphone that doesn't work. The browser may have been denied permission to use the device. Another app may already be using the camera or microphone. Or no hardware may be available at all.

Those three causes give the nephew three questions for the student. Did she deny the browser permission? Is some other program using the device? Does her computer have a camera and microphone?